Doctolib's remote agents, the coding agents that the healthcare company built on Claude Code, accounted for 10% of all pull requests at Doctolib, according to Anthropic's case study. For every bug identified, an agent proposed a fix. Half of those proposed fixes were accepted and merged by the team that owned the affected product.